**Can we set different retention periods for chats and coding sessions in Claude Desktop, or is it one setting for everything?**

You can set them separately. Claude Desktop v1.52386.0 (2026-09-10) added three integer keys to managed configuration, one per surface: `chatSessionRetentionDays` for the Chat retention period, `coworkSessionRetentionDays` for Cowork, and `codeSessionRetentionDays` for Code. Those are the MDM (device management) names used in plist or registry deployment. If you deliver configuration as JSON, through a local file or a bootstrap URL that serves remote configuration, the same settings sit under `sessionRetention` with shorter names. The day counts below are only examples:

```json
{
  "sessionRetention": {
    "chatDays": 30,
    "coworkDays": 60,
    "codeDays": 90
  }
}
```